A marketing operations specialist, Grace, got a link from a vendor's dashboard with her access key embedded at the end. She pasted the whole link into a terminal command meant to hook the vendor's service up to her claude.ai account, and the command refused with `That address looks like it has a secret`.

The command was Claude Code's `claude mcp add --web`, which adds a remote MCP (Model Context Protocol) server to claude.ai as a connector. It stops when the URL appears to contain a secret.

Grace can remove the secret from the address and try again:

```bash
claude mcp add --web vendor https://mcp.example.com/mcp
```

Her other option is to use claude.ai/customize/connectors, as the message itself says. If the cleaned address still contains a `?` or `&`, she puts it in quotes so that her shell passes it whole.